The Safety Case endpoints are one of three parts of the Compliance API with their own credential rule. They accept some Compliance Access Keys, not all of them, and Console Admin API keys. The second part is the Activity Feed, open to any key with `read:compliance_activities`, and the third is flagged-message reading, which uses an access token. Every remaining endpoint requires a Compliance Access Key that carries the relevant scope.